# Worked example: one request traced through three Agent SDK hooks

A developer builds a repository assistant on the Claude Agent SDK and registers three hooks, which are callbacks that the SDK fires at set moments in the agent loop. All three events are available in the Python and TypeScript SDKs. A user then sends the prompt "Clean up the build directory."

**The prompt is sent.** `UserPromptSubmit` fires at this moment. Injecting additional context into prompts is its common use, and the developer's callback adds a note that says which directory holds the build output.

**A tool call is requested.** Suppose Claude asks to run a `Bash` command that would delete more than the build output. `PreToolUse` fires before any tool executes, and that timing is why it commonly validates inputs and blocks dangerous commands. The callback examines the command and rejects it.

**The loop is short-circuited.** Because the `PreToolUse` hook rejected the call, the SDK does not execute the command and nothing is deleted. Claude receives the rejection message where the command's output would have been. Suppose the next request is a narrower command that passes the check. That one runs normally and its result feeds back to Claude.

**The agent finishes.** `Stop` fires at the end. Validating the result and saving session state are its common uses, and the developer's callback does both: it confirms that the build directory is empty and records the session state in the application.

In order of firing, `UserPromptSubmit` shaped the input, `PreToolUse` stood in front of each tool call, and `Stop` checked the outcome.